**An assigned user doesn't see Claude in Office yet**

Up to 72 hours can pass between the end of an admin's manifest deployment and the moment an assigned user sees the new add-in, and a restart of Excel, PowerPoint, Word, or Outlook may be needed. The place to look depends on the app and system. Windows users of Excel, PowerPoint, and Word check Home, Add-ins, while Mac users check Tools, Add-ins. Outlook users open an email and look at the message ribbon to find the Claude for Microsoft 365 add-in.